**I'm new to agents. What does Claude actually do with the memory tool the very first time, when nothing has been saved yet?**

The Claude Cookbook tutorial "Memory & context management with Claude Sonnet 4.6" (published May 22, 2025) shows this in its first code review session. The memory tool (`memory_20250818`) lets Claude write notes to files under `/memories`, and the first run had three steps. Claude checked its memory and found it empty. It then reviewed a multi-threaded Python web scraper and identified a race condition: multiple threads modified shared state (`self.results` and `self.failed_urls`) without synchronization. Finally, it stored that concurrency pattern in memory for future reference. An empty memory didn't block the review, and the session ended with a saved note that a later conversation could read.